**Q: What columns should a flat qPCR table have if I follow the flattening guide in Anthropic's bio-research plugin?**

The flattening guide of the instrument-data-to-allotrope skill, part of the bio-research plugin in the anthropics/knowledge-work-plugins repository, explains how to turn hierarchical ASM JSON into flat tables with one measurement per row. Its standard column set for qPCR has twelve columns:

```
sample_id, target_name, well_position, ct_value, ct_mean, ct_sd,
quantity, quantity_unit, amplification_efficiency,
analyst, measurement_datetime, instrument_serial_number
```

The set opens with `sample_id`, `target_name` and `well_position`, followed by three Ct columns: `ct_value`, `ct_mean` and `ct_sd`. The quantity and its unit sit in separate columns, `quantity` and `quantity_unit`, ahead of `amplification_efficiency`. The last three columns, `analyst`, `measurement_datetime` and `instrument_serial_number`, also close the guide's sets for cell counting, spectrophotometry and plate reader / ELISA data.